**A fallback that can cost twice**

Retrying at standard speed after a 429 response may slow a Claude API request in two ways. Output is slower, and when the two speeds keep separate cached prefixes, the retry starts with a cold prompt cache. Handling for rate-limit responses should therefore be designed in advance, after confirming the rate limiting and cache-sharing behavior of fast mode, the option chosen with the `speed` field.